An endpoint administrator at a regional hardware retailer set a rule on every computer that limits which servers Claude Desktop may connect to. It holds on recently updated machines, but on older installs it appears to stop applying some time after launch.

The version explains it. Claude Desktop v3.1623.0 or later reads `sshHostAllowlist`, `disableDesktopLocalSessions` and `disableSshSavedPasswords` from two places: server-managed settings, pushed through the admin console, and Claude Code's MDM policy or managed settings file on the computer. On versions before v3.1623.0, these keys by default apply from server-managed settings alone once Desktop has fetched them.

The keys restrict SSH hosts, turn off sessions that run on the device, and turn off saved SSH passwords. While older versions remain in the fleet, he needs to set each key in server-managed settings too. These controls are available to organizations on Team or Enterprise plans.